An astronomy club's observing planner shows members a few lines on how it picked tonight's targets. The volunteer who built it entered those few lines as a cost twice: once as an extra charge for writing them, and once as the size of the reasoning carried into the next question.

Both entries are wrong for thinking on the Claude API. The short text is a summary of Claude's thinking, and writing that summary has no charge. Billing follows the full thinking behind it. When Claude generates the thinking, all of it is billed as output tokens. If the thinking block then stays in the context on later turns, which depends on the model, it is billed as input at the length of the full thinking. A three-line summary of 3,000 tokens of thinking therefore counts as 3,000 input tokens on the next turn.